Luis runs a food truck and subscribed to Claude Pro through Google Play. After upgrading to the Claude Max plan, he sees a full-price charge with nothing deducted and suspects that the days he had already paid for are gone.

This is how Claude upgrades work for Google Play subscriptions. The full price of the new plan is charged at the time of the upgrade, and the unused value of the previous plan is converted into extra days on the new one. Luis keeps the value of his remaining time, but it never appears as a discounted charge.

He can see the effect in his renewal date, which lands a few days later than a full month after the upgrade.